**A stream type check that returns `False` after upgrading to v1**

If a branch guarded by `isinstance(obj, Stream)` stops running for results of `client.messages.stream()` once the Anthropic Python SDK is on version 1, the reason is the removal of a compatibility shim. In `0.x` that shim made the check succeed while issuing a `DeprecationWarning`. `Stream` fits only raw streams from `create(stream=True)`; the helper's objects are `MessageStream` or `AsyncMessageStream`.

```python
# Before
from anthropic import Stream

if isinstance(obj, Stream):
    ...

# After
from anthropic.lib.streaming import MessageStream

if isinstance(obj, MessageStream):
    ...
```